During a reorganization, the owner of a consulting firm's Claude organization wants to pause staff contributions to the shared workflow collection. He hesitates, worried that dozens of items people depend on will be erased.

Turning Publishing off doesn't delete anything. Publishing is the Team and Enterprise setting, in the "Policy" tab of Organization settings > Plugins & skills, that controls user submissions of skills and plugins to the organization library. With it off, published items stay in the library until an owner removes them, and shares with specific people or groups aren't affected.

He should warn staff about two effects. A publish in progress at that moment is stopped, and its author needs to publish it again. Skills shared organization-wide under the older "Share with organization" setting are hidden, except from their authors, while Publishing is off.